**Q: The Claude Cookbook session browser example uses Haiku. Does that mean I should use Haiku for my production agent too, or the history features won't suit it?**

No, that choice was about the demo. The Claude Cookbook session browser tutorial for the Python Claude Agent SDK, published March 30, 2026, set:

```python
MODEL = "claude-haiku-5-5"
```

It picked `claude-haiku-5-5` because its demo sessions are short and were meant to be cheap and fast; they exist only so there is something to list and browse. For a real product, choose whichever model fits your agent and pass it through the `model` option of `ClaudeAgentOptions`.